Once a scheduled job is storing attestation activities from `GET /v1/compliance/activities`, a possible next step is expressing them in a schema other than the Compliance API's own Activity object. Anthropic covers one such target for Security posture events in a page named "Map Security posture events to OCSF". The four letters in that title stand for Open Cybersecurity Schema Framework, and the events being mapped are Activity Feed activities of type `org_security_control_attestation_updated`.